**Q: I'm about to create my first Claude deployment on Microsoft Foundry and see "Hosted on Anthropic" and "Hosted on Azure". I want to upload files and use Skills. Does the choice matter?**

It does: pick Hosted on Anthropic. Four features work on Foundry only with that hosting option, namely the Files API, Agent Skills (Messages API), code execution and programmatic tool calling. A Hosted on Azure deployment returns a 400 for each of them.

All four are generally available on the first-party Claude API, Claude Platform on AWS and Foundry, and none is supported on Amazon Bedrock or Google Cloud Vertex AI. Hosting options also vary by model on Foundry: Claude Opus 5.6 is Hosted on Anthropic only, while Claude Sonnet 5.6 has both.